# Comparison: Claude's legal connectors versus its legal plugins

Anthropic's Claude changelog introduced two kinds of component for connecting Claude to legal software: new MCP connectors and practice-area plugins. They arrived together but do different jobs.

| | MCP connectors | Practice-area plugins |
|---|---|---|
| How many | More than 20 | 12 |
| Job | Link Claude to software legal teams already rely on | Package the tasks lawyers run most |
| Oriented toward | The legal software stack | Legal roles |
| Position | The layer underneath | The layer on top |

Connectors face outward, toward a team's existing tools. Anthropic names four kinds of software to mark out their range: contract lifecycle systems, research platforms, document management and e-discovery. A question such as "can Claude link to this kind of legal system?" is therefore a question about connectors.

Plugins face the lawyer. Each one corresponds to a single legal role and opens with a short setup interview. Through that interview the plugin gathers the user's playbook, escalation chain, risk calibration and house style. A question such as "how does Claude pick up our house style?" is therefore a question about plugins and their interview.

The changelog's one-sentence summary draws the same line between the two: "New connectors reach the legal software stack, and 12 practice-area plugins package the tasks lawyers run most."